**Q: After adding a plugin to a live session in the TypeScript Agent SDK, how can I tell it really loaded?**

Look at what `reloadPlugins()` returns. With TypeScript Agent SDK v0.3.301 or later, the code below adds one plugin directory to the running session and then prints the path of every plugin in that session. Here `q` is the `Query` object that `query()` returned:

```typescript
const result = await q.reloadPlugins({
  addPlugins: [{ type: "local", path: "/home/user/plugins/another-plugin" }]
});

console.log(result.plugins.map((plugin) => plugin.path));
```

A successful load puts `/home/user/plugins/another-plugin` in the printed list. Two outcomes signal a loading problem: the path is absent from the list, or the `reloadPlugins()` call rejects. Remember that each `addPlugins` path must be absolute.